**Q: I'm new to all this and about to add Socket to Claude. Will I have a long list of tools to learn, or is it small?**

It is small. Under its Tools heading, the Socket plugin's listing in the Claude marketplace names exactly one tool, `depscore`. Socket is a server for scanning dependencies, built on the Model Context Protocol (MCP), and `depscore` is the only tool name that the listing shows for it. The listing describes what the plugin as a whole does: it audits packages from npm, PyPI, Cargo and more inside your chats, and Claude returns security scores from 0 to 100 across five dimensions.